**Q: Two odd things in my Terraform output from `anthropic_effective_spend_limits`: one person's spend has a decimal point even though it's supposed to be cents, and another shows `"0"` though I know they've been using it. What's going on?**

Both fit how `items.period_to_date_spend` works in this Anthropic Terraform provider data source. The attribute is the member's spend so far in the current period, given as a non-negative decimal string in the minor unit of `currency` (cents for USD). Metered usage is not rounded to whole cents, so the value may carry fractional minor units up to three decimal places, as in `"12050.5"`. As for the zero, the attribute reads as `"0"` when the spend reading is temporarily unavailable, so `"0"` does not always mean that nothing was spent.